A mobile developer notices that her messaging app decodes incoming images to build thumbnails before the recipient taps anything. She wants to know how a security review would treat that code. In the Early Reachability Audit of the Claude Security plugin for Claude Code, it falls under the interaction boundary, which covers code that runs on receipt of attacker-controlled input with no action by the victim. Such code is called 0-click.

For a network daemon every remote path is 0-click, so the boundary does its differentiating work in client and agent software like hers. There, message receipt, auto-decoded media, previews and background sync run parsers without the victim opening anything. Her thumbnail decoder is early against the interaction boundary, and as a parser of attacker-controlled input it belongs in the audit's ranked inventory.